After enabling automatic checks on add-ons, an administrator at a logistics company assumed that everything staff installed would be reviewed. Then a dispatcher added a plugin marketplace of his own and installed a plugin from it, and no check ran.

Skill scanning in Claude Desktop on third-party (3P) leaves out plugins from marketplaces and from the organization plugins directory, along with the skills inside those plugins. The dispatcher's plugin came from a marketplace, so it was outside the scan. The administrator can close this route by stopping users from adding their own marketplaces. Plugins from the company's own marketplace or directory also go unscanned, so their files need the administrator's own review. App versions matter as well: before Claude Desktop 20.10192.0, plugins that users upload aren't scanned either, so older installs have that additional gap.